**Reasoning by set difference: three AWS lists for one beta**

On-demand compaction, where an application sends the `compaction` parameter and gets a summary block back, is in beta (`compact-2026-09-04`) on three AWS routes. Their model lists are easier to remember as a shared core plus additions.

The core consists of nine models listed on all three routes: Claude Haiku 5.5; Claude Sonnet 5 and 5.5; Claude Opus 4.7, 4.8, 5 and 5.5; and Claude Fable 5 and 5.1.

*Amazon Bedrock's Messages API* adds two models to the core, Claude Mythos 5 and Claude Mythos 5.1, for eleven in total.

*Claude Platform on AWS* adds five: Claude Sonnet 4.6, Claude Sonnet 5.6, Claude Opus 4.6, Claude Opus 5.6 and Claude Fable 5.2. Its fourteen models equal the Claude API's list with the Claude Mythos models removed.

*Amazon Bedrock (bedrock-runtime)* adds those same five along with Claude Mythos 5.1 and Claude Mythos 5.2, reaching sixteen. It lists neither Claude Mythos 5 nor Claude Mythos Preview. This route works through the InvokeModel API, with the beta sent in the request body.

Three conclusions follow. An application on a core model, such as Claude Opus 4.8, finds the feature listed on any of the three routes. One on Claude Fable 5.2 has two choices, Claude Platform on AWS and bedrock-runtime. Although bedrock-runtime has the longest list, it doesn't contain the shorter Bedrock Messages API list, because Claude Mythos 5 appears only on the latter.